An operations engineer, Farid, inherits a remote Model Context Protocol (MCP) server that still connects to clients over the older web transport based on server-sent events. It has been marked as outdated for a long time without disappearing, and his manager asks whether moving off it can wait indefinitely.

The transport is HTTP+SSE, deprecated since protocol version `2025-03-26`. MCP specification revision 2026-07-28 reclassified it as Deprecated under the feature lifecycle policy (SEP-2596). In that formal state, a feature remains part of the specification but is scheduled for removal, and new implementations should not adopt it.

Farid's answer is that the move belongs on the roadmap. Implementations should migrate from HTTP+SSE to Streamable HTTP, and any new remote server his team builds should use Streamable HTTP from the start.